**Q: My understanding is that scheduled tasks in Claude Desktop ask the provider for a one-hour cache. Is that still how it works on our third-party deployment?**

It changed if your install runs without the Admin Console. In Claude Desktop v19.28495.1 (2026-12-15), scheduled tasks on third-party (3P) installs without the Admin Console began asking the model provider to cache the conversation for five minutes instead of an hour. The five-minute cache costs less to write. There is a trade-off, though: a run that pauses for longer than that can cost more. If your scheduled tasks include long pauses, consider this change when you review their cost. The release described it only for installs without the Admin Console.